Finding out why the Claude API rejected a returned thinking block as "bound to a different conversation" is a comparison of two requests: the one that just failed with a 400, and the one that led the model to produce the block. Look for differences in `system`, in `tools`, and in any message before the block. Future conversations avoid the failure when the application only adds to the history and never rewrites it, which is called keeping the history append-only.